Ctrl+G is the shortcut for the external editor in Claude Code, Anthropic's agentic coding tool. Version 2.1.286 improved it so that the editor opens on the line the cursor is on in the prompt. The improvement has a condition: it applies to editors that take a line number.